A developer who wants a cached prompt in the Claude API to have a one-hour lifetime extends the ordinary cache marker with one more key. The basic prompt caching marker is `"cache_control": {"type": "ephemeral"}`. The hour is written as the string `"1h"`, and the key that takes it is `ttl` (time to live), which yields this JSON:

```json
"cache_control": {"type": "ephemeral", "ttl": "1h"}
```